Measuring how an email list is growing, and testing signup variants against each other, can take into account confirmed opt-ins, attribution, subscriber quality, cost and downstream outcomes. The Claude marketplace plugin Email List Growth - Automations.app assigns this measurement and A/B testing work to its skill named email-signup-testing-and-attribution, one of 16 in the package.